Some hosting changes for Claude in Microsoft Foundry touch only the deployment name in `model`, while others also require a different endpoint and different credentials. The deciding factor is where the replacement deployment (Hosted on Azure or Hosted on Anthropic) gets created. Placing it beside the old deployment preserves the endpoint URL and authentication. Placing it elsewhere means repointing both. That location is the Foundry resource, which the Python SDK names in the `resource` argument of `AnthropicFoundry`.

```python
from anthropic import AnthropicFoundry
from azure.identity import DefaultAzureCredential, get_bearer_token_provider

token_provider = get_bearer_token_provider(
    DefaultAzureCredential(), "https://ai.azure.com/.default"
)

client = AnthropicFoundry(
    resource="example-resource",  # changes if the new deployment is in a new resource
    azure_ad_token_provider=token_provider,
)
```